`apps-plugin-sdk` is an agent skill shipped in ONLYOFFICE Developer Tools, a Claude marketplace plugin. It builds, audits and explains plugins for ONLYOFFICE Apps (formerly DocSpace) that are made with the Plugins SDK. Its description says to use it whenever someone wants to create, scaffold, extend or change a plugin of that kind.